**Q: Config file has a single `memory_beta` setting shared by two deployments: Claude API and Claude Managed Agents for Amazon Bedrock. OK or not?**

Not OK, because the two platforms want different values in the `anthropic-beta` header on memory store endpoints. Split the setting by deployment.

For the Claude API, where memory stores live at `/v1/memory_stores` and its sub-resources:

```http
anthropic-beta: agent-memory-2026-07-22
```

For Claude Managed Agents for Amazon Bedrock:

```http
anthropic-beta: managed-agents-2026-04-01
```

Joining both names into one shared value doesn't solve it. On the Claude API the memory header replaces the Managed Agents header for these endpoints, and a request that includes the two together comes back with a `400` error.